A team pricing region-restricted Claude inference on Amazon Bedrock or Claude Models on Google Cloud (Google managed) should consult the partner's price list, because those platforms set regional pricing independently. Three other platforms share one rule: the first-party Claude API, Claude Models on Google Cloud (Anthropic managed) and Claude Platform on AWS. On these, US-only inference with Claude 4.6 and later models is billed at 1.1 times standard token prices. That factor is Anthropic's data residency multiplier.